**How much will measuring dropped reasoning cost, and how is it limited?**

Imagine a folder of 300 recorded requests to Claude Haiku 5.5, to be replayed on `/v1/messages` to see whether history edits invalidate thinking blocks. The Claude API bills all 300, so the estimate is 300 times their input size at freshly fetched rates. Get approval for the full measurement budget before sending anything. To try a smaller portion first, the Python script `drop_block_probe.py` accepts a ceiling on requests through `--max-requests` and a ceiling on conversations through `--max-conversations`.